**Five Claude Code extensions and what each handles**

CLAUDE.md, skills, MCP, subagents, and hooks each solve a different problem in Claude Code:

- CLAUDE.md handles always-on context.
- Skills handle on-demand knowledge and workflows.
- MCP handles external connections.
- Subagents handle isolation.
- Hooks handle automation.

Real setups combine them. One might use CLAUDE.md for project conventions, a skill for the deployment workflow, MCP to connect to a database, and a hook to run linting after every edit.